Ownership, lifetimes, nullability and interface contracts can stay implicit in one programming language and be demanded by another. During a migration, every place in the code where the new language makes such a demand is recorded in a single flat table that implementing agents search with grep instead of reading in full. The Claude Code Migration Kit calls this table the gap inventory, and its artifacts are `prompts/02` and `templates/inventory.tsv`.